**Nothing follows the incomplete response on an MCP SSE stream**

Once an MCP server writes an incomplete response to an SSE stream, it is forbidden (MUST NOT) to put any further message on that stream, so the incomplete response is the last message there. Streaming is only one option, and the encouraged choice is to return the message as a standalone response instead. These rules come from the ephemeral workflow, for tools with no server-side state, in Model Context Protocol proposal SEP-2322 (Multi Round-Trip Requests, created 2026-02-03, status Final), and they govern the message called `InputRequiredResult`.